**Timeline: what is decided at save time and at session creation**

Two moments matter for a delegating agent in Claude Managed Agents (beta): when its definition is created or updated, and when a session starts with it. Throughout, "listed agents" means the saved agents in `subagents.predefined_agents` (for direct delegation) and in `workflows.predefined_agents` (for background workflow runs).

**Moment 1: the agent is created or updated**

The platform takes a snapshot of the configuration. Each listed agent is resolved to a version and stays on it, so edits made afterwards to a listed agent's definition do not flow into the delegating agent. This holds for both lists.

Inference geography is validated here too. The value is `inference_geo` inside the `model` of an agent definition. The delegating agent and everything that it lists must share one pinned geography, or else all of them must be unpinned. Pinning only some of them is a mismatch, and a mismatch in either list produces a 400 validation error.

**Moment 2: the session is created**

Agent configuration overrides take effect. They can swap out the MCP servers of the agent that the session runs, as well as the servers of its `self` copies, which are the copies enabled by a `{"type": "self"}` entry.

If an override changes any geography pin, the geography check runs again. An agent that saved cleanly can still be rejected at this stage.

The environment adds one more test when it is `limited`. Every MCP server declared by the session's agent or by a listed agent needs its host in `allowed_hosts`, and otherwise session creation fails with a 400 error. Setting `allow_mcp_servers` to `true` in the environment's networking disables that test.